Claude helps university administrators with work such as drafting policy and onboarding communications, reviewing transcripts, and building budgets, according to Anthropic's higher education page. On the question of rollout, Anthropic says that institutions can deploy Claude across departments with the security and compliance controls they need.